Where does the token go when a Claude Managed Agents (beta) agent uses an MCP server that needs authentication? The agent definition is the wrong place, since it only declares the server. The credential for the server's URL is kept in a vault, and the vault is attached when a session is created. In the Anthropic Java SDK, the session builder makes that attachment with `.addVaultId(...)`.

```java
var session = client.beta().sessions().create(SessionCreateParams.builder()
    .agent(agent.id())
    .environmentId(environment.id())
    .asyncTools(BetaManagedAgentsSessionAsyncToolsEnabledParams.builder().build())
    .addVaultId(vault.id())
    .build());
```